`tool_choice` affects adaptive thinking in the Claude Messages API when it forces a tool call. Adaptive thinking normally lets Claude decide per request whether to reason, including before its first call in a tool loop. With a forced call, the response begins with the tool call itself and contains no thinking. Forced tool use also isn't accepted everywhere: some Claude models reject it.